**Q: Am I right that most chats on Hume's EVI are pretty short, a few minutes on average?**

On the average, yes. Anthropic's Hume AI case study reported that an average conversation on EVI, Hume's Claude-integrated voice-to-voice AI platform, lasted 3 minutes. Some ran far longer, with many conversations extending beyond 30 minutes. For overall volume, the case study said users had conducted over 1 million distinct conversations totaling nearly 2 million minutes of interaction time. Its headline metrics give the total a little differently, as over 2 million minutes of AI voice conversations completed.